A generic plugin template needs an organization's own tools and workflows filled in before it fits that organization, and a plugin that is already configured sometimes needs refinement. Anthropic handles both jobs, first-time setup and later tweaking of a Claude Code plugin, with a single skill. That skill is cowork-plugin-customizer, found in the cowork-plugin-management plugin inside the anthropics/knowledge-work-plugins GitHub repository.